**Memo to finance: Claude costs that stay on our own bill**

To: Finance
From: Platform engineering

You asked whether Linked billing moves all customer-driven Claude API spend off our account. It moves some of it. Linked billing lets a customer link their own Claude organization to our OAuth app, and we then choose, request by request, whether Anthropic bills them or us. It is available on the Claude API's Messages API as a beta, and that status is the same for every model, so switching models does not take us out of the beta. Parameters and behavior may change, and the feature might not be suitable for production use.

Please keep two budget lines that we fund ourselves:

1. **Message batch work.** Our weekly translation job runs through Message Batches, which can't charge a linked customer.
2. **Billable code execution.** The spreadsheet analysis feature relies on it. If we mark one of those requests for the customer, the Claude API turns it away with a 400. The way to get it through is to send it with our organization as the payer.

You also asked what a mistake would cost. Suppose an engineer marks one request in the translation batch for a customer. That request is refused, and neither we nor the customer is charged for it. The remaining requests in the batch proceed normally and land on our bill as expected. The loss is the missing translation, which has to be resubmitted.

One assumption sits under both lines: Anthropic has not limited our organization to billing customers. An organization under that limit can't pay for model requests itself.